Maintaining Ruby code for a Claude model released before Opus 4.6 and Sonnet 4.6 means sizing the thinking budget by hand. With `max_tokens: 8000`, for instance, a budget of 500 is too small because the floor is 1024, and a budget of 8000 is too large because it has to stay under `max_tokens`. A value such as 2048 satisfies both rules. The Anthropic Ruby SDK takes it in the shape `thinking: { type: "enabled", budget_tokens: N }`.

```ruby
max_tokens: 8000,
thinking: { type: "enabled", budget_tokens: 2048 }
```